**Worked example: finding the earliest grant on a project with the Claude Compliance API**

An administrator wants to know which active role assignment on a Claude project is the oldest. The List project collaborators endpoint of the Claude Compliance API can answer this because of how it orders results: collaborators are sorted chronologically by `granted_at`, and ties are broken by the UUID of the underlying role assignment.

The basic call carries no query parameters:

```bash
curl https://api.anthropic.com/v1/compliance/apps/projects/$PROJECT_ID/collaborators \
    -H 'anthropic-version: 2026-10-21' \
    -H "Authorization: Bearer $ANTHROPIC_COMPLIANCE_API_KEY"
```

With `limit` omitted, the endpoint returns at most 20 results. The parameter is optional and ranges from a minimum of 1 to a maximum of 100. Since only the first entry matters here, the administrator appends `?limit=1` to the URL. Suppose that the 200 response is:

```json
{
  "data": [
    {
      "granted_at": "2019-12-27T18:11:19.117Z",
      "role": "admin",
      "type": "user",
      "user_id": "user_id"
    }
  ],
  "has_more": true,
  "next_page": "next_page"
}
```

Three fields in this entry appear on every collaborator, whatever kind it is. The `type` here is `"user"`, an individual. The `granted_at` value, in RFC 3339 format, dates the grant to 27 December 2019. The `role` is `"admin"`, one of the four possible project roles alongside `"editor"`, `"owner"` and `"viewer"`. Because `has_more` is `true`, the project has additional assignments that come after this one in the order.